`stop_reason: max_tokens` tells a Claude API caller that the response hit `max_tokens`, the cap on one response's length. Handle such a response as a failure. Retrying is rarely a good fix: with the cap unchanged, most capped attempts fail a second time, and with a higher cap the caller pays for the wasted first attempt in addition to the retry.